**Streaming responses and errors after the 200**

A streaming response from the Claude API is delivered over server-sent events (SSE), and it can fail after the API has already returned status 200. The standard handling built on HTTP status codes does not apply to such an error, which arrives as an error event in the stream. The SDK does not retry it, so your code has to catch it.